# Why the Claude API has user profiles

Anthropic ties every Claude API request to the organization that made the call. That link is simple when a company uses Claude for its own work. It gets more complicated when the company's customers, called end customers, use Claude through the company's product or platform. Their requests arrive under the company's organization too, and this holds even when those customers never see the name Claude.

The shared attribution carries a risk. Without user profiles, the usage of a single end customer can lead to a restriction or a ban on the entire organization that sends the requests.

User profiles change the unit that Anthropic can distinguish. With them, Anthropic can separate one end customer's API traffic from two other streams: the organization's own usage, and the traffic of its other end customers. A restriction or a ban can then apply to that one user profile instead of the whole organization.

This separation does not depend on Anthropic learning who the end customers are. An organization can create and use user profiles without sharing identifying information about the people or businesses behind them.

Consider a platform with many customers, one of whom uses Claude in a way that draws a ban. If the platform has no user profiles, the ban can land on the platform's organization. If the platform has a user profile for each customer, the ban can land on that customer's profile alone.